Authentication errors are a Claude Code error category that deals with signing in. `Not logged in · Please run /login` belongs to it, and the message itself names the `/login` command to run. `Couldn't save your login` is classed the same way, as is `Sign in again to take your previous account or API key off the config file.`